**Q: Checking my understanding of Claude for Manufacturing: `rfq-to-quote` consults the same approval rules at each gate, and its Sales page doesn't change anything in our systems. Correct?**

Both points are correct. The `rfq-to-quote` skill has four approval gates and tells Claude to load `shared/approval-gates.md` at every one. That file explains what a yes covers and how to say where the chain stopped. For the Sales command-center page, Claude loads `shared/command-center.md`, which covers the page and why it is never a write. The page shows commercial performance for the period and carries the intake record and the quote by reference. It is an artifact that you place yourself, and nothing is written to a system.